The Claude for Open Source Program, Anthropic's offer of 6 months of free Claude Max 20x, invites maintainers and library authors to apply. This group covers people who maintain packages that others build on. Any one of three thresholds fits the category: 500 or more dependent repos, 100 or more dependent packages, or 200,000 or more combined monthly downloads across any registry. Registries that count include npm, PyPI, crates.io, RubyGems, or similar ones.